While vetting a name for a language-learning app, a startup's general counsel sees that the only close match is an older registration, now abandoned, covering unrelated goods. She wonders whether she can treat it as harmless. The `/ip-legal:clearance` skill in the ip-legal plugin of Anthropic's claude-for-legal repository does not answer that for her. When it finds similar marks and the senior mark (the earlier one) is weak, old, in a different class or abandoned, it flags the question for attorney review, stating that the triage will not make this call. The skill itself notes that a dead mark is not a bar but can be relevant to fame and to a predecessor's rights. Its standing rule is to flag when uncertain and leave the decision to the attorney, and it never concludes "not confusingly similar."